Which template suits a new Claude Code plugin agent depends on what the agent does. If it validates, checks or verifies something, the match is the validation template, Pattern 3. An agent that creates code, tests or documentation fits the generation template, Pattern 2, while one that analyzes code, pull requests or documentation fits the analysis template, Pattern 1. All three system prompt templates appear in `system-prompt-design.md`, part of the plugin-dev toolkit in Anthropic's `claude-plugins-official` repository.